Two organizations may see different header sets on the verdict requests Anthropic sends them. One whose administrator configured custom request headers gets those, and one that holds a signing secret gets `webhook-*` signature headers. Both can rely on a common core, with `Accept-Encoding` set to `identity`, `Content-Type` set to `application/json`, and `User-Agent` set to `anthropic-dlp/1`. These are the fixed headers of Inference hooks (Claude Enterprise only), sent on every call to an AI security server.